# Worked example: reading cache miss statistics in Claude Code status line data

Claude Code sends a status line script (the command behind the customizable bar at the bottom of Claude Code) a `prompt_cache` object on stdin, in v2.1.251 or later. Here is part of one:

```json
"prompt_cache": {
  "requests": 14,
  "misses": 2,
  "expected_rebuilds": 1,
  "hit_ratio": 0.91,
  "cache_write_tokens": 352000,
  "miss_recache_tokens": 310200,
  "last_miss_at": 1738425230,
  "last_miss_cause": {
    "causes": ["tools_changed"],
    "tools_added": 2,
    "tools_removed": 0
  },
  "miss_causes": {
    "tools_changed": 2
  }
}
```

The main conversation has recorded 14 API requests this session. Two count as `misses`, meaning that they re-processed content the cache already held. The test has thresholds: the re-processed amount must be more than 5% and at least 2,000 tokens of what the request could have read from cache, with no compaction or tool-result clearing to explain it. One rebuild did follow a compaction or a clearing of old tool results, so it sits under `expected_rebuilds`.

Of the 352,000 tokens written to the cache this session (`cache_write_tokens`), the two missed requests wrote 310,200 (`miss_recache_tokens`).

A `hit_ratio` of 0.91 means that cache reads made up 91% of all input tokens this session, where the total counts cache reads, cache writes and uncached input. Had those counts all been zero, the field would be `null`.

For diagnosis, `last_miss_at` holds the time of the latest miss in epoch seconds and is `null` in a session with no misses. `last_miss_cause` names what Claude Code identified as the likely cause of that miss, and `miss_causes` tallies this session's diagnosed misses under the same cause names. Here both misses were attributed to `tools_changed`. These two cause fields require Claude Code v2.1.260 or later.